**"A program copied it, so nobody read it"**

That was the reasoning of a developer tuning a podcast show-notes writer on the Claude API, who let the page generator pull in every judge comment, held-out cases included. The reasoning fails. In an eval hillclimb (rounds of changes scored on an eval set with a held-out test split), the session that proposes changes reads no transcripts itself, which is why a custom results page beyond `report.html` is built with a script. The script is no shield, though. Whatever it embeds gets read when that session opens the page to check it, and the held-out content has then leaked. The script should emit links to test-split transcripts, artifacts and judge explanations and leave their contents out of the page.